**The application span as the outer layer of a Claude API trace**

The application span is the OpenTelemetry span that a Java program creates itself, and in a connected Claude API trace it is the outermost of three layers. It contains the SDK span from the Anthropic Java SDK, and the SDK span in turn contains the API span. This arrangement results from where the call is made: the SDK is invoked inside the application's span.

```text
application span > SDK span > API span
```